Lucia coordinates volunteers for a food bank. On Monday she dictated a dozen requests in one voice message, and now she can't recall which are underway and which are stuck waiting on her. She also notices that the job of tracking invitation replies appears finished, although three people haven't answered.

The place to look is the Tasks tab in the phone app for Claude Duet (research preview), the proactive agent she gave the list to. Tasks, found among the tabs at the bottom of the screen, displays what Claude Duet is working on and highlights anything that needs her input.

Claude Duet can close a task on its own when it can see that the task is over. It sometimes may do so too early. In that case Lucia can reopen the task, which is the fix for her reply tracking.